`AlreadyExists`, says `kubectl`, and a developer at a board-game distributor is about to ignore it. She uninstalled last quarter's connection between Claude and the warehouse tools, and she is now reinstalling into the same namespace.

For a Claude Enterprise MCP tunnel, that namespace error can be ignored only after one check:

```bash
kubectl -n mcp-tunnel get secrets
```

If the list has no Secret left over from the removed install, she can continue. Leftovers matter because the stack's setup component keeps any certificate authority (CA) that it finds in the namespace.

If an old Secret does appear, she chooses another install name that contains `mcp-tunnel`, then repeats the step under that name: creating the namespace and storing the connect token. Should her first attempt have created a `tunnel-connect` Secret in the old namespace, she deletes that Secret.